**`amount` and `list_amount` are strings in cents**

Both `amount` and `list_amount`, returned by `GET /v1/organizations/analytics/cost` in Claude Platform's beta Usage and Cost Analytics API, are decimal strings denominated in cents and written with six decimal places. In this `cost` object, the discounted cost is $412.80 USD and the list-price cost is $516.00 USD:

```json
{
  "currency": "USD",
  "amount": "41280.000000",
  "list_amount": "51600.000000",
  "requests": null
}
```

Dividing either parsed value by 100 gives dollars.